A solo accountant bills clients for phone time and keeps forgetting which calls she took. She wants a personal app that shows her own Zoom Phone calls so she can fill in timesheets on Friday.

The matching permission is Zoom's classic OAuth scope `phone_call_log:read`. The classic scopes reference in the Zoom plugin's oauth skill, under `partner-built/zoom-plugin` in `anthropics/knowledge-work-plugins`, describes it as "View your call history information," meaning the history of the user herself. Five APIs are associated with it: Get user's call history, Get user's call logs, Get call element, Get call history detail and Get call log details. All five retrieve information, which suits a timesheet helper that looks calls up. Her app would request `phone_call_log:read` and call those APIs for the list of calls and their details.